A recycling company's engineer has found why Claude's secret for a weighbridge service was refused: a block entry lists that host alongside two others, in a Bundle that belongs to the finance team.

The error was `credential_host_restricted` in the Claude Tag API (beta, Claude Enterprise organizations only), and the blocking item is a domain entry. Before editing, the engineer confirms that lifting the block is safe everywhere that entry's Bundle applies. Then:

- Update the entry to list only the hosts that must stay blocked, here the other two.
- Replace any wildcard that covers the weighbridge host.
- Delete the entry if no hosts would remain.

Should the API refuse the change, the engineer makes it in claude.ai.